Binti, a child welfare technology company, planned at the time of Anthropic's customer case study to expand Claude's role across the entire child welfare continuum. It intended to do so while maintaining its commitment to human-led AI. The future applications mentioned included identifying kin who can support a child and helping families access critical resources, always with human judgment at the center.